The example GOTCHA in the `lessons.md` template of Anthropic's On-Call Kit shows how to log a tool surprise, since a GOTCHA is the log's one-line format for surprises that are not incidents. In this made-up illustration, a team's code-search tool silently treats files containing multibyte UTF-8 as binary and returns no matches, costing an hour on phantom "reverted" code. The rule it draws is: "When evidence says something impossible, suspect the measuring instrument first."